**Troubleshooting: distributing and installing `.mcpb` files for Claude Desktop**

An MCP Bundle (MCPB) is a `.mcpb` zip archive that contains a local MCP server and a `manifest.json`, and Claude Desktop installs it as a desktop extension.

**"I can't find a way to submit my MCPB to the Claude directory."**
The directory no longer takes MCPB submissions, and its desktop extension listings are deprecated. The file reaches users directly, and they install it in Claude Desktop themselves.

**"My server has to stay local, but I still want it in the directory."**
Put the local MCP server inside a plugin, then submit that plugin. A plugin is the way to distribute a local server through the directory.

**"A user has the file and doesn't know how to install it."**
Offer any of three methods. The user can double-click the `.mcpb` file, drag and drop it into the Claude Desktop window, or select it from **Settings > Extensions > Advanced settings > Install Extension…** inside Claude Desktop. If one method is awkward for that user, suggest another.

**"I need help and don't know where to ask."**
Match the channel to the kind of problem:

| Problem | Where it goes |
| - | - |
| A bug in MCPB, or a feature request for it | GitHub issues of `modelcontextprotocol/mcpb` |
| A question about the MCP protocol | The MCP specification repo, `modelcontextprotocol/modelcontextprotocol` |
| A general Claude Desktop problem | Claude support |